**When my agent runs a shell command on self-hosted Claude Managed Agents, what can that command actually touch?**

Whatever the worker process can touch. A worker is the program that takes work from your server and runs the agent's shell and file tools. The agent's `bash` tool is a real shell that carries the worker process's permissions and network access, and the worker adds no isolation around it. If the worker can read a file or reach a host, so can the agent's command.

The boundary is therefore whatever the worker runs inside. When you start a worker yourself, put it in a disposable container or VM, and keep anything you need to protect out of that container or VM.